**Decision guide: reading and copying stored sessions in the TypeScript Claude Agent SDK**

In the TypeScript Claude Agent SDK, a `SessionStore` adapter keeps session transcripts in your own backend. Eleven functions switch from the local filesystem to that store when given a `sessionStore` option: `query()`, `startup()`, `listSessions()`, `getSessionInfo()`, `getSessionMessages()`, `renameSession()`, `tagSession()`, `deleteSession()`, `forkSession()`, `listSubagents()`, and `getSubagentMessages()`. The cases below cover the choices that are easy to get wrong.

**You want the conversation as the agent would see it on resume.** Use `getSessionMessages({ sessionStore })`. It returns the linked, post-compaction message chain. Auto-compaction replaces earlier turns with a summary, so the result may be much shorter than what is stored, for example 18 messages from 503 raw entries.

**You want the complete raw history.** Call `store.load(key)` directly. It includes the pre-compaction turns and the metadata entries.

**You want an independent copy of a session.** Use `forkSession({ sessionStore })`. It reads the source entries, rewrites each `sessionId` field, remaps the message UUIDs, and appends the result under a new key. A copy made at the adapter level, such as `CopyObject`, would yield a transcript that still references the old session ID, and for that reason the SDK does not use such a shortcut.

**You want to list a session's subagents.** Use `listSubagents({ sessionStore })`, but first confirm that the adapter implements the optional `listSubkeys` method, which this function requires.

**You want one subagent's messages.** Use `getSubagentMessages({ sessionStore })`. It relies on `listSubkeys` if the adapter has it and otherwise falls back to the direct subpath.